`/plugin uninstall` was improved in Claude Code 2.1.71 to disable project-scoped plugins in `.claude/settings.local.json` instead of modifying `.claude/settings.json`, so the change doesn't affect teammates. The release also improved deduplication of MCP servers provided by plugins. A plugin-provided server with the same command or URL as a manually configured server is skipped, which prevents duplicate connections and tool sets. These suppressions are shown in the `/plugin` menu.